**How many Claude Agent SDK sessions fit on one machine?**

*Capacity planning. I'd like a formula rather than a guess.*

Every session runs in its own subprocess, so the number of concurrent sessions on a host is bounded by how many subprocesses its RAM can hold. Size each host like this:

```text
agents per host = (host RAM - overhead) / (per-session RAM ceiling)
```

The per-session ceiling has to be measured. Run a representative session out to your target length, under the tool load you expect, and record its peak RSS (resident set size, the memory the process holds in RAM). Avoid using an idle reading, because memory use grows with session length and tool activity.